Two fixed rules apply to the route that you give a self-hosted Claude Managed Agents server for a model gateway accepting Amazon Bedrock's InvokeModel requests: the address starts with `https://` and finishes with `/invoke`. Between them, `{model}` stands where the model ID belongs. The value `"https://llm-gateway.example.com/v1/model/{model}/invoke"` satisfies all of this. It goes in `inference.gateway.url`, next to `format: bedrock-invoke`, on a server whose `inference.provider` is `gateway`.